**Commit Commands: Commit Messages That Follow the Repository's Style**

Commit Commands is a plugin listed in the Claude marketplace on claude.com. It streamlines git workflows with commands for committing, pushing and creating pull requests, and it automates common git operations. Its marketplace listing showed 171,244 installs.

A commit in git is a recorded set of changes, and a commit message is the text that describes those changes. Commit Commands generates this message with AI and writes it to match the style conventions that the repository already uses. Two features support that work. The first is automatic analysis of staged and unstaged changes. Staged changes are edits already marked for the next commit, while unstaged changes are edits that have not yet been marked, and the plugin examines both kinds. The second is message generation based on recent commit history, meaning that the plugin draws on the repository's latest commits when it composes a new message.

The most direct way to use these features is a slash command, which is an instruction typed with a leading slash:

```
/commit
```

Typing `/commit` stages the changes automatically and creates a commit whose message is AI-generated.

The plugin's listing also counts a safeguard among its key features: protection against accidentally committing sensitive files. The example of such a file given in the listing is `.env`.